**Q: Planning a Claude model migration next quarter. What savings are realistic, and where could it backfire?**

Two levers apply. The upgrade itself saved up to 40% on typical workloads in Anthropic's tests, and up to 87% per solved task on a coding benchmark. It can backfire: two upgrades cost more in some tests, and Claude Fable 5.2 scored lower on one research benchmark. On SWE-bench Pro and Terminal-Bench 3 there was no quality loss, and most upgrades gained. The second lever is a prompt audit, a review of your prompts against the model you now run. It saved 14% on both upgrades tested, cost no quality (one improved), and ran faster because of fewer tool rounds. Test the new model on your own tasks before switching.